**Why the answer arrives in pieces**

After switching his camera shop's assistant to send articles as search result blocks with citations enabled, Dmitri saw only the first sentence of each reply on screen. His display code read one piece of text and stopped.

When Claude answers from citation-enabled search results (retrieved documents sent as `search_result` blocks), the Claude API returns the answer split into text blocks. A text block that uses a search result also has a `citations` list. One such block, shown as Python:

```python
{
    "type": "text",
    "text": "You can start a return from the Orders page.",
    "citations": [
        {
            "type": "search_result_location",
            "source": "help.example.com/returns",
            "title": "How to return an item",
            "cited_text": "Start a return from the Orders page. Returns are free.",
            # ...plus a few fields that locate the quote
        }
    ],
}
```

Dmitri's code should go through all the text blocks, display each one, and read `citations` on the blocks that have it.